**`AskUserQuestion` at the Segment 1 approval gate**

`AskUserQuestion` is the tool Claude calls at the Segment 1 approval gate of the QuickDesign UGC video pipeline (quickdesign plugin), after surfacing the clip's public URL, which the `--wait -o <seg1.mp4>` step prints. It offers three options:

- "Looks right — render Segs 2..N", recommended if Segment 1 is clean
- "Re-render Seg 1", to tweak the prompt, reference, duration or quoted speech
- "Cancel the multi-segment plan"

Audio extraction and the parallel generation of the remaining segments proceed only on "Looks right".